A museum's IT coordinator, Tomás, has asked the whole exhibitions team who added Claude to their Slack channel. Nobody remembers doing it, and the audit log lists no inviter. He wonders whether Claude wanders in by itself.

With Claude Tag, Claude's Slack integration, three paths produce a join with no recorded inviter:

- A member selected **Add to channel** on a channel that Claude suggested in a direct message.
- A member selected **Approve and post** on a message Claude drafted in a direct message for a public channel it wasn't a member of.
- The public channel's name matches an auto-join channel pattern that an admin set.

Outside these paths, Claude doesn't join a channel unprompted. Tomás can ask teammates about those two buttons specifically, since Slack's log doesn't show the selection. He can then review the patterns on the **Advanced** tab of the workspace's page or the **Slack** page in Claude Tag settings.